The error code `slack_channel_enabled` tells a Claude Tag API caller (beta, Claude Enterprise organizations only) that a Slack channel was left in place because Claude is on in it. It comes with HTTP `400`, and it appears whether Claude is on through the channel's own setting or through an inherited one. The fix is to turn Claude off on the channel itself rather than on its workspace, then send the removal again. Organizations with a restricted compliance configuration are an exception, because their requests remove a channel while Claude is on.